Why are some sessions left with no files at all once their sandbox is gone? On a self-hosted Claude Managed Agents server, that happens when nothing holds the files apart from the sandbox, so removing the sandbox removes them too. Pausing the agent is one action that ends sandboxes, even for sessions that were idle, and an unpause can't undo that loss. The sessions affected in this way are those that have no `/workspace` volume.